**Q: I'm writing my first Claude Code plugin and added some hooks. Claude Code reports "hooks.json declares PreToolUse/PermissionRequest". Aren't those valid event names? What do I need to change?**

What needs to change is where the events sit in the file. In a plugin's `hooks.json`, the hook events belong under a key named `hooks`. When Claude Code reports `hooks.json declares PreToolUse/PermissionRequest` for your plugin, open its `hooks.json` and move the events, such as `PreToolUse` and `PermissionRequest`, so that they are nested under the `hooks` key.